**Q: I contribute to the Model Context Protocol from outside the United States. I assumed the antitrust rules were a US-only matter. Right?**

No, that assumption is mistaken. Under the Model Context Protocol (MCP) Antitrust Policy, participants in the project and contributors to it use their best reasonable efforts to comply in all respects with two sets of law. The first is all applicable state and federal antitrust and trade regulation laws. The second is the applicable antitrust or competition laws of other countries. The policy groups both under a single term, "Antitrust Laws". The commitment is also not limited to people who attend meetings: the policy's word "participants" covers contributors to the MCP project as well, so it includes you.